**Q: What should our offboarding email tell an EFS customer about their storage bucket and key? I figured "tear it all down" once the profile is gone.**

Tell them to keep everything in place. When your platform deletes an Enterprise Frontier Safeguards (EFS) customer's user profile on Claude Platform, the customer should keep their bucket, any key, and Anthropic's access to both. This holds even though archiving their linked workspace, which comes before the delete, detaches the bucket.

Ask the customer to let you know before they remove Anthropic's access. Your platform should talk to its Anthropic account team before that removal happens.